An operations lead, Ingrid, maintains an internal page that sorts error text into categories so that colleagues know where to look. Several Claude Code messages puzzle her because they talk about features and settings, not passwords or keys. Claude Code nevertheless classes all five as authentication errors.

Two report that something is switched off for the whole organization: `Scheduled tasks are off for your organization` and `Routines are off for your organization`. Two concern the organization's settings: `Your organization's settings need an update` and `Couldn't load your organization's settings. Check your connection`. The fifth is `Restart Claude Code to finish signing in`.

Ingrid lists them under authentication and notes that two carry their own instruction, one to check the connection and one to restart Claude Code. The classification applies in the CLI, the Desktop app and cloud sessions alike.